# Before and after: Claude Mythos 5.1 compared with Claude Mythos 5.2

Claude Mythos 5.2 has the same capabilities as Claude Fable 5.2, but only organizations verified through Anthropic's verification programs, such as the Cyber Verification Program, can use it. Check your organization's access to Claude Mythos 5.2 first, and make this edit only afterward:

```python
model = "claude-mythos-5-1"  # Before
model = "claude-mythos-5-2"  # After
```

| | Claude Mythos 5.1 | Claude Mythos 5.2 |
|---|---|---|
| Input, per million tokens | $10 USD | $8 USD |
| Output, per million tokens | $50 USD | $40 USD |
| Prompt cache reads, per million tokens | $0.25 USD | $0.20 USD |
| Reads the other version's thinking blocks | No | Yes |

**The price rows.** All three rates are lower on the newer model. The cache read row applies to these two models alone, since that price differs by model.

**The thinking row.** A conversation begun on Claude Mythos 5.1 can continue on Claude Mythos 5.2 with its earlier reasoning intact. The reverse move loses the newer model's reasoning: the API removes the Claude Mythos 5.2 blocks that Claude Mythos 5.1 can't read, and the request still succeeds. The Fable pair behaves alike, so a fallback from Claude Fable 5.2 leaves Claude Fable 5.1 working without Claude Fable 5.2's blocks.

**A difference outside the table.** The prefix check detects edits to `system`, `tools` or earlier messages in a conversation whose thinking blocks are sent back. On Claude Mythos 5.2, failing it produces a 400 error. Amazon Bedrock users should treat this as a breaking change from Claude Mythos 5.1. Code that alters any of those three inputs between requests needs the prefix check test, run against `claude-mythos-5-2`.